HIPAA readiness on the Claude API applies a broader set of privacy and security safeguards than zero data retention (ZDR). These are encryption, access controls, and audit logging, which protect protected health information (PHI) throughout its lifecycle. The arrangement does this rather than requiring immediate deletion. If your organization handles PHI, HIPAA readiness is the arrangement to use, and you do not also need ZDR.